**Self-test: true or false on Claude for Foundation Models**

Each statement concerns Claude for Foundation Models, Anthropic's Swift package that makes Claude a server-side language model in Apple's Foundation Models framework on iOS 27, macOS 27, visionOS 27, and watchOS 27 (all in beta). Decide before reading the answer.

**1. "A session can tell Claude to halt when it writes `END`."**
False. This asks for a stop sequence, a string that ends generation. The package has no setting for it, because the Foundation Models provider protocol that Apple defines contains no equivalent.

**2. "The integration is itself a beta, so it can send beta headers."**
False. The two are unrelated. Apple Foundation Models support does have beta status on the Claude API's Messages API for all models. Beta headers, however, are among the features that Apple's protocol cannot represent, and the package gives an app no means of sending them.

**3. "An app can submit thousands of prompts as one batch through `LanguageModelSession`."**
False. Batch processing has no place in Apple's protocol and is therefore unavailable through the package.

**4. "Image input works, so the Files API must work as well."**
False. Images go through the framework's standard session API for models whose capabilities include image input, and the package converts them to the Claude API's image format. The Files API is a separate feature with no protocol representation, so the package does not expose it.

**5. "Choosing a different Claude model unlocks these features."**
False. The limit comes from what Apple's protocol can express. Direct Messages API access in another language is available through Anthropic's Client SDKs.